Missed detail in answers about a dense chart is a sign that Claude Fable 5.1 may need a way to look more closely. With complex visual material, this model does its best work through a repeated cycle: analyzing, cropping to a region, then checking visually what it found. Developers support that cycle by giving the vision task tools to crop and zoom.